Agent view in Claude Code, introduced by Anthropic on May 11, 2026, lists a user's sessions in rows. Each row carries four pieces of information: the session itself, whether that session needs the user's input, the contents of its last response, and when the user last interacted with it.